**Which tool outputs deserve validation before Claude's script uses them?**

Two traits mark a custom tool as needing extra care: it relays data from outside sources, or it takes input from users. Output from such a tool could contain an executable command or a fragment of code, and injection is possible when that output ends up interpreted or executed. The exposure arises because results arrive as strings with unrestricted content that the execution environment might act on. Validating them before use is the guidance for programmatic tool calling on the Claude API, which needs code execution version `code_execution_20260120` or newer.